# Troubleshooting: Get Artifact Activity results look incomplete

These entries cover the Claude API's Get Artifact Activity endpoint, an HTTP GET to `https://api.anthropic.com/v1/organizations/analytics/artifacts` that reports the artifacts an organization created on one day. It needs an API key with the `read:analytics` scope.

**Rows have no `product`, `rbac_group_id` or `user_id`.** This is expected for an ungrouped request. Each of those fields shows up only when its dimension was listed in `group_by[]`, the parameter that breaks results out per product, per RBAC group or per member. To see which surface created the artifacts, group by `product`.

**`rbac_group_name` is absent or null.** The name is supplied next to `rbac_group_id` when name resolution is available. A deleted group or an unresolvable name yields null, so join on `rbac_group_id`.

**It is unclear which fields a parser can rely on.** Every row in `data` carries five: `artifact_type` (a string), `is_shared` (a boolean), and the numbers `artifacts_created_count`, `distinct_user_count` and `published_artifacts_created_count`. Treat the rest as optional.

**The day seems wrong or is rejected.** Check that `date` is a UTC day written as YYYY-MM-DD, for example `date=2026-09-01`, and not before 2026-01-01. Data typically lags by one day, and the error for a too-recent date names the latest available day. With curl, also check that `-G` accompanies `-d`, since that pair places `date` in the query string of the GET:

```bash
curl -G https://api.anthropic.com/v1/organizations/analytics/artifacts \
    -H 'anthropic-version: 2026-10-21' \
    -H "Authorization: Bearer $ANTHROPIC_API_KEY" \
    -d 'date=2026-09-01'
```

**A request omitted `anthropic-version`.** That omission is allowed, because the header is optional on this endpoint. The command above includes it with the value `2026-10-21`.